An interactive fiction game for visionOS 27 asks Claude for a scene and wants generation to halt as soon as a marker such as "END SCENE" appears. The developer looks for a Swift parameter that takes such strings.

On the Messages API, this capability is called stop sequences. It is not available through Claude for Foundation Models, the beta Swift package that lets Apple's `LanguageModelSession` drive Claude, because Apple's Foundation Models provider protocol has no representation for it.

If the marker exists only to delimit a piece of text, the package's structured output can return that piece as a typed field:

```swift
@Generable
struct StoryScene {
  @Guide(description: "Scene text") var text: String
}

let response = try await session.respond(to: "Write the opening scene.", generating: StoryScene.self)
```

This needs a model whose capabilities include structured output, which all compiled-in model constants do.